"Delegating your first task in Claude Cowork" is a video tutorial from Claude Academy with a running time of 4 minutes. It introduces the basics of Claude Cowork, the product for handing complete tasks to Claude. The video walks through how to set up folder access and connectors, how to delegate a first task, and how to review Claude's plan before Claude makes changes on the viewer's machine.